# Code review: a Python collector for the Claude for Government Compliance API

The submitted function polls the audit event feed and forwards events to a SIEM. `fetch`, `forward` and `save_watermark` are the team's own helpers, and `fetch` sends a GET request to `/gateway-api/v1/compliance/activities`.

```python
def run(watermark):
    params = {"since": watermark, "limit": 500}
    while True:
        page = fetch(params)
        for event in page["data"]:
            if event["type"] in KNOWN_TYPES:
                forward(event)
        save_watermark(max(e["created_at"] for e in page["data"]))
        if not page["has_more"]:
            break
        params["after_id"] = page["data"][-1]["id"]
```

**The cursor is wrong.** `after_id` is being filled with an event's `id`. It must receive `page["last_id"]`. The `first_id` and `last_id` values are opaque cursors, to be returned unchanged and never constructed by the client.

**The watermark moves too early and too far.** It is saved inside the loop, before all pages are read. Save it once, after `has_more` comes back false. Set it to one hour before the newest `created_at` seen in the run, since an event can show up in the feed later than a newer event did.

**Nothing removes duplicates.** With the one-hour overlap, consecutive runs will see some events twice. Event `id` values are stable and unique, so skip any `id` already forwarded. That check also makes it safe to retry a page after a failure.

**The type filter drops data.** Types are named `resource.action`, as in `user.signed_in`, and more may be added over time. Remove the `KNOWN_TYPES` check and forward unfamiliar types.

Requested change for the paging line:

```python
params["after_id"] = page["last_id"]
```